**Q: I assumed that once Claude for Manufacturing publishes our Operations dashboard, it's shared with the team and I can trust any "updated" message. True?**

The sharing part is mistaken. The dashboard is private until the user shares it; no skill shares it, and no skill says that it is shared. The word "updated" is tightly restricted by the plugin's `command-center.md` rules: a skill may say it updated a dashboard only when the publish call returned a URL in that same run. Otherwise it must say the page was offered, meaning produced in the conversation for the user to place. An honest report reads "Updated **Fairview: Operations Command Center**, `<url>`. Private to you until you share it." A claim like "Updated the Operations command center" with no URL behind it is false, and a plant person who believes it will stop checking.